**Credentials for Claude Models on Google Cloud (Anthropic managed)**

Out of habit, an engineer at a ferry operator starts to run `ant auth login`. His team has decided to reach Claude through Google Cloud for its passenger-notice generator, and he assumes that a browser sign-in or an API key comes first.

Neither applies. To call Claude Models on Google Cloud (Anthropic managed), the `ant` CLI uses Google Application Default Credentials. He sets those up, then supplies a project ID and workspace ID through `--google-cloud-project` and `--google-cloud-workspace-id`, or through `ANTHROPIC_GOOGLE_CLOUD_PROJECT` and `ANTHROPIC_GOOGLE_CLOUD_WORKSPACE_ID`.

Adding Anthropic credentials can work against him. An API key, an authentication token, a configuration profile, or Anthropic's federation variables can take precedence over the Google Cloud settings, so competing settings should stay unset. `ant auth status`, given the same flags if he used flags, confirms the outcome: the `Google Cloud` row should be marked `(active)`.